Safety Cases and Safety Notices, parts of Claude's Compliance API, are reachable with a Console Admin API key (`sk-ant-admin01-...`) only when the key was created while the Safety Cases API was available to the organization. A key made before that point does not gain the access later. Apart from these two resources and the Activity Feed, this key type has no Compliance API reach: an endpoint that needs any other scope returns 403 Forbidden.